**Q: I installed Anthropic's bio-research plugin and my scvi-tools run keeps breaking. Is there one place that covers the usual errors?**

Yes. The scvi-tools skill in the bio-research plugin, which lives in the GitHub repository anthropics/knowledge-work-plugins, includes a troubleshooting guide at `bio-research/skills/scvi-tools/references/troubleshooting.md`. It consolidates how to diagnose and resolve common issues across all scvi-tools models rather than covering only one of them. The guide opens with a quick-diagnosis table that pairs each symptom with a likely cause and a quick fix. Detailed entries follow, grouped by kind of problem, including data format issues such as non-integer counts and sparse matrix errors, GPU and memory issues such as CUDA running out of memory, training issues, and integration issues. The entries state a cause and give code for fixing it.